**My teardown job can't delete a Google Cloud Storage bucket registration. The error code mentions a workspace policy. Which setting is blocking it?**

If `error.details.error_code` is `external_storage_in_workspace_policy`, your organization's policy lists that bucket. For customer-owned storage in Enterprise Frontier Safeguards (beta), that listing blocks the delete of the External Storage, which is Anthropic's record of the bucket. Go to the Claude Console, remove the bucket from the policy, and send the same Admin API delete again. Don't confuse this code with `external_storage_in_use`, which means a workspace has used the bucket and you need your Anthropic account team.